**Q: If my `PreToolUse` hook breaks in Claude Code's Code Mode, the tool call is always blocked, correct?**

Not always, because the outcome depends on how the hook fails. In Code Mode, the experimental Claude Code feature in which Claude writes JavaScript that makes several tool calls in one step, there are two default outcomes. When a `PreToolUse` hook doesn't finish, expect the tool call to be refused. When the hook fails in another way, the call can still run. If you use such a hook to hold back certain tool calls, account for the second case, since by default a failed hook doesn't guarantee a refusal.